A deployment job for a warehouse inventory assistant can read the list of Anthropic alert receivers without trouble. When it tries to add a new one with the same service account key, it gets a `403`.

The job is calling organization webhooks, a Claude API beta under `/v1/organizations/webhooks` (header `webhooks-2026-10-07`). A `403` there means the account's role doesn't include the permission the request needs, and the error names that permission, which makes the response body the first thing to read.

With a personal or service account key scoped to the organization, the account's organization role decides what's allowed. Listing or getting endpoints takes `developer` or `admin`. Creating, updating, or deleting endpoints, or replacing a signing secret, takes `admin`. An account with `developer` produces exactly this symptom. The job can switch to an account with `admin`, or use an Admin API key, which can make all of these requests.